A power cut at a paper mill stops a maintenance script midway. Its log shows requests sent with no reply recorded: a new plugin version, a change of the version that members get, a marketplace default, and a deletion. The engineer has to decide what to replay.

After a `500`, a `503`, or a lost response, the Plugins API for Claude Enterprise treats requests in three groups:

- **Safe to repeat:** reads, validations, served-version changes, and setting an installation setting or a marketplace default.
- **Check first:** an upload might already have been stored.
- **Expect a possible `404`:** deleting a plugin or removing an installation setting returns `404` on repeat if the first request succeeded. That counts as success when the IDs in the request are right.

He replays three entries and investigates the upload before sending it again.